Onboarding success rose measurably in the week after an internal tools team revised the copy of its onboarding flow's error messages, Anthropic reports. The revisions were recommended proactively by an AI agent on the team, which was working toward the goal "make product onboarding more helpful." Anthropic calls such a wide-reaching goal a north star, and it gives this case as an example of agent proactivity in its June 24, 2026 article "Building effective human-agent teams."